A freelance web developer suspects something is off with her Claude Code installation, and the instructions file her team checked into the repository has grown very long. She wants one command that looks over her setup.

That command is `/doctor`. Claude Code 2.1.205 turned it into a full setup checkup that can diagnose and fix issues, and `/checkup` is an alias for it:

```
/doctor
/checkup
```

Version 2.1.206 added a check that addresses her long file: `/doctor` proposes trimming checked-in `CLAUDE.md` files by cutting content Claude could derive from the codebase.

She should also know where certain warnings went. Since 2.1.203, the "claude command missing or broken" warnings no longer appear when Claude Code starts. They show up in `/doctor` and `/status` instead.